Why might a principal on Claude Platform on AWS still reach a model after synchronous inference has been denied? Batch inference has its own IAM action, and a deny on the synchronous action does not block it. The reverse holds as well: denying batch creation does nothing to synchronous requests. To shut off model calls completely, the policy must name two actions in its deny, `CreateInference` and `CreateBatchInference`.